**Which Clio is meant? A guide to telling the two versions apart**

Clio is Anthropic's system for privacy-preserving analysis of how its AI products are used. Anthropic runs it for more than one purpose, and the protections differ by purpose, so any question about Clio should begin by identifying the kind of run.

*If the run is for research or for analyzing product usage in aggregate,* information is anonymized, and Anthropic employees get no access to raw user conversations or to customer-specific data. Several privacy safeguards operate together. Two of them are minimum aggregation thresholds and automated verification, and their job is to make sure a result reveals nothing about an individual or about a small group of customers.

*If the run is meant to improve Anthropic's safety systems,* a different, safety-focused version of Clio is in use. Its results can be traced back to individual accounts. The protection Anthropic describes here is strict access control: only a small number of authorized staff can view those results.

Three common questions show how the distinction works in practice.

1. "Can employees read raw conversations through Clio?" For research and aggregate usage analysis, they cannot.
2. "Can a Clio result be connected to an account?" For safety-focused runs it can, and viewing is limited to a few authorized staff members.
3. "What stops an aggregate result from exposing a handful of customers?" Safeguards that include the minimum thresholds and automated verification serve that purpose.

Anthropic states the anonymization and no-employee-access protections for the research and aggregate uses. They should not be quoted as a description of the safety-focused version.